# Reference card: calling the tool runner in six Claude SDK languages

Teams that ship services in more than one language need the exact spelling of the tool runner method in each. The tool runner is the SDK abstraction that stands in for a hand-written agentic loop, meaning the cycle of calling the API, checking `stop_reason`, running tools, appending results and repeating. Error wrapping, result formatting and conversation management all happen inside it.

Every SDK places the method under its beta messages namespace:

| Language | Method |
|---|---|
| Python | `client.beta.messages.tool_runner()` |
| TypeScript | `client.beta.messages.toolRunner()` |
| Java | `client.beta().messages().toolRunner()` |
| PHP | `$client->beta->messages->toolRunner()` |
| C# | `client.Beta.Messages.ToolRunner()` |
| Go | `client.Beta.Messages.NewToolRunner()` |

Two spellings are easy to get wrong. Java reaches the namespace through method calls, `beta()` and `messages()`, and Go adds the prefix `New`.

Usage has three steps: write each tool as a function, hand the list of tools to the method, and collect the final message when the loop has completed. In Python, with `create_calendar_event` and `list_calendar_events` already defined as tool functions through the `@beta_tool` decorator, steps two and three look like this:

```python
final_message = client.beta.messages.tool_runner(
    model="claude-opus-5-6",
    max_tokens=1024,
    tools=[create_calendar_event, list_calendar_events],
    messages=[{"role": "user", "content": "What is on my calendar on Monday, March 30, 2026?"}],
).until_done()

for block in final_message.content:
    if block.type == "text":
        print(block.text)
```

The call to `.until_done()` drives the loop to its end and returns the last message. That message's `content` is a list of blocks, and the readable answer is in those whose `type` is `"text"`.